Juno, the company behind a Claude-based AI health assistant for people with chronic illness, says that getting a chronic illness diagnosis in the U.S. is often slow and expensive. By Juno's own figures, reported in Anthropic's case study on the company, the cost is on the order of $30,000 per patient. Diagnosis is Juno's larger goal.